**Q: My Claude Code session on our self-hosted runner says `The server has refused to renew this session's access to the model`. I have work to finish today. Do I have to sit and wait?**

No. Start a new session to keep working without waiting for a new token. The message means the session's `CLAUDE_CODE_OAUTH_TOKEN` expired and the runner's requests for a replacement were answered with HTTP 400.

If the new session fails too, find out whether a proxy or gateway of your own gave that HTTP 400 answer. When none did, contact your Anthropic account team and give them the ID of the first session, so note that ID down. Self-hosted environments are in public beta on Team and Enterprise plans.